`ctx.report_progress(progress, message)` is the method that Anthropic's mcp-builder Python guide (`anthropics/skills`) lists for reporting progress during long operations. It belongs to `Context`, the object FastMCP can inject into a tool through a `ctx: Context` parameter. For logging, the same guide names `ctx.log_info(message, data)`, `ctx.log_error()` and `ctx.log_debug()`. Its `advanced_search` example awaits both kinds of call:

```python
# Report progress for long operations
await ctx.report_progress(0.25, "Starting search...")

# Log information for debugging
await ctx.log_info("Processing query", {"query": query, "timestamp": datetime.now()})
```